**Q: If I write a Go struct literal for an assistant turn without setting a role, won't the Claude API receive an empty one? This is SDK v2.**

No. In v2 of the Go SDK, which uses API version `2026-10-21`, each role has its own message type, and each type marshals its own role into the JSON. You pick the role by choosing the type and placing it in the matching field of the `MessageParam` union, and you leave `Role` out:

```go
// v1
anthropic.MessageParam{
	Role:    anthropic.MessageParamRoleAssistant,
	Content: blocks,
}

// v2
anthropic.MessageParam{OfAssistant: &anthropic.AssistantMessageParam{
	Content: blocks,
}}
```

Note the `&`, because the union's fields hold pointers. The other two roles follow the same pattern: `OfUser` takes a `*UserMessageParam`, and `OfSystem` takes a `*SystemMessageParam`.